**Q: Some of our machines use a policy helper in Claude Code's managed settings. Will adding our org ID make them follow the Enterprise Admin Console too?**

It won't. A computer whose managed settings use a policy helper ignores your console, and listing your organization's ID in `forceLoginOrgUUID` or `allowedAdminConsoleOrgUUIDs` doesn't change that. Your console settings, such as the provider on the **Connection** page, don't apply to Claude Code in the terminal on that computer. When you review managed settings for conflicts with the console, check each computer for a policy helper.